**Testing a thinking tweak before release**

*I added a system prompt line telling Claude to reason less, tried it on one question, and it felt faster. Good to ship?*

Measure it first. Under adaptive thinking, Claude chooses separately for every request whether and how long to think, so a single try says little about your traffic. Take one set of requests and run it twice, once with your change and once without. Then compare four things between the runs: how often Claude thinks, the output token count, latency, and the quality of the answers. Your impression of speed touches just one of those four. The same procedure applies to any steering change on the Claude API, whether you edit the prompt or move to another effort level.